`new Anthropic({ openTelemetry: false })` builds an Anthropic TypeScript SDK client with OpenTelemetry tracing switched off. The boolean `false` takes the place of the configuration object (with `tracerProvider` and `traces`) that the `openTelemetry` constructor option otherwise accepts. The setting is passed to the constructor, so it applies to the client being created.

```typescript
import Anthropic from "@anthropic-ai/sdk";

const quietClient = new Anthropic({ openTelemetry: false });
```